Chaining `auto_pager()` onto a list call makes the Anthropic Rust SDK (in beta) read the whole collection from the Claude API. A list method on its own returns a single page of results. With `auto_pager()`, you pull items one by one using `try_next().await?`, and the SDK requests further pages whenever it needs them. This loop prints the ID of every model:

```rust
let mut models = client.models().list(ModelListParams::new()).auto_pager();
while let Some(model) = models.try_next().await? {
    println!("{}", model.id);
}
```